One pasted riddle in a trivia-night question checker sent Claude into a very long stretch of reasoning, and the developer wanted a guarantee that no single call could run up a bill like that again.

`max_tokens` gives that guarantee on the Claude API. It is a hard limit for each request, and it covers thinking (Claude's reasoning before it answers) and the reply text together. Since both are billed as output tokens, the limit caps what one request can generate.

Two cautions apply. Thinking and text share the allowance, so a value that's too low cuts off the answer; it needs room for the reasoning as well as the verdict. And when the checker runs a tool loop to look up facts, each request in the loop has its own `max_tokens`, so the limit doesn't bound the loop's total.